"Multiphase sequencing" names a quality pattern in the description of `Workflow`, the custom tool for running parallel agents in Anthropic's orchestration mode example (Claude API, Python SDK, `claude-opus-5-6`). It means four separate workflow calls, with results read before the next phase begins. Two other patterns share the paragraph:

```python
"Quality patterns: adversarial verification (a second wave of agents checks the first "
"wave's findings against the source), a completeness critic (one agent hunts for what "
"the others missed), and multiphase sequencing (understand, design, implement, and "
"review as separate workflow calls, reading results between phases)."
```